Reproducing a first-time user's experience of the **Continue with Claude** dialog box (beta) takes a browser with no session in your product and an email address your product has no account for, which lets the run create a fresh account. The Claude account behind that address needs the ability to add connectors. Its plan matters too: Team and Enterprise might block the attempt or add the connector organization-wide, so Free, Pro, Max or Ultra is preferable when available. These are the prerequisites for testing sign-up from your connector on its claude.ai test page.